Skills, as described in "The Claude Code guide for startups" (August 20, 2026), are "reusable instruction files that encode your team's standards and context." The guide says they can help keep development aligned as building becomes more democratized, since feature prototypes from any contributor still have to be integrated into a product that feels like a cohesive whole. It adds that skills can get new developers and non-technical employees onboarded and running quickly.